To get a discovery report on the brand materials held in connected platforms, a user runs `/discover-brand`. For brand voice guidelines, which can be drawn from transcripts, documents, discovery reports or any mix of them, the command is `/generate-guidelines`. When guidelines need to be applied as content is created, `/enforce-voice` does it. These are the three commands of Brand Voice, a Claude marketplace plugin.